**The 0.5 mark for low-confidence cells**

A prediction score below 0.5 puts a query cell in the low-confidence count, the score being the cell's maximum prediction probability from scANVI:

```python
low_conf = adata_query.obs['prediction_score'] < 0.5
print(f"Low confidence cells: {low_conf.sum()} ({low_conf.mean()*100:.1f}%)")
```

The mean score over the query is reported alongside that count. For a visual check, scanpy's `sc.pp.neighbors` runs with `use_rep="X_scANVI"`, `sc.tl.umap` follows, and the UMAP is colored by `predicted_cell_type` and `prediction_score`. Together these checks form the step that evaluates predictions in the label transfer workflow of the scvi-tools skill, part of the bio-research plugin in Anthropic's knowledge-work-plugins repository.